`userdata`, from the `google.colab` module, gives a notebook access to environment variables stored in Google Colab secrets. The Claude Cookbook tutorial "How to build a RAG system using Claude and MongoDB" (March 6, 2024) imports it with the other Python modules of its data loading step, then uses it to read the Hugging Face token:

```python
from google.colab import userdata

hf_token = userdata.get("HF_TOKEN")
```